The firewall at a port authority blocks outbound traffic except to approved hosts. A developer approved the login provider's address for the berth-scheduling agent's self-hosted Claude Managed Agents server and wonders whether that one rule is enough.

It may not be. For each `auth.issuers` entry (an OpenID Connect issuer whose tokens the server accepts), the server fetches signing keys from the `issuer_url` host and from the `jwks_uri` host that the issuer's discovery document names. A network that limits outbound connections must admit both hosts. The `issuer_url` must also match the `iss` claim of the issuer's tokens exactly.

There is a route with no firewall rule. Set `jwks_file` to the path of a JSON Web Key Set file, and the server reads signing keys from it and never contacts the issuer.

```yaml
auth:
  issuers:
    - name: port-staff
      issuer_url: https://login.example.com
      audiences: [berth-scheduler]
      jwks_file: /etc/cma/issuer-jwks.json
      roles:
        - group: planners
          role: user
```